**A subagent's custom tools disappear, leaving only a warning**

Mei wrote a few inventory lookup tools in her own app and attached them to one agent's definition. After upgrading, that agent still follows its other options, but the tool server is ignored and a warning appears.

Version 0.3.327 of the Claude Agent SDK for TypeScript deprecated this placement. An MCP server supplies tools to a session, and `createSdkMcpServer()` creates an SDK MCP server. Since that release, such a server inside an agent's `mcpServers` is ignored with a warning, while the other options still apply.

Mei should move the server out of the agent and into the top-level `mcpServers` option. The move has a side effect that she needs to plan for: a server at the top level gives the main session its tools.